`isAgentMessage()` and `isAgentToolUse()` pick out the events that show progress in a Claude Managed Agents stream read with the Anthropic Java SDK (beta). For a message event, the code walks the content blocks and prints the text of each block that has text. For a tool-use event, `name()` supplies the tool the agent is using.

```java
if (event.isAgentMessage()) {
    event.asAgentMessage().content().forEach(block -> block.text().ifPresent(textBlock -> System.out.print(textBlock.text())));
} else if (event.isAgentToolUse()) {
    System.out.println("\n[Using tool: " + event.asAgentToolUse().name() + "]");
}
```